# Four assumptions about EFS status, corrected

Platforms that offer Enterprise Frontier Safeguards (EFS) through the Claude API track each customer in the `programs.efs` field of the customer's user profile. The claims below sound reasonable, and each is false.

**"An approval is a single yes-or-no value."**
Beside the overall `status`, `programs.efs` has a `features` object that spells out what the approval covers. Its keys are `data_retention_exemption`, `cmek`, `storage`, and `human_review_exemption`. Each key holds its own `status`, either `active` or `inactive`, as in `"storage": { "status": "active" }`. On a typical approved profile, the overall status and all four features read `active`.

**"A webhook subscription reports every change."**
The `user_profile.program_status_updated` event is not sent for these changes, which need a scheduled check:

- a user profile is deleted
- a status moves to `pending` because the platform marked the customer
- a user profile without EFS approval is declined
- the change happens while the endpoint is disabled or not yet registered
- the last delivery retry for the change fails

**"The scheduled check can skip profiles with an old timestamp."**
A profile's `updated_at` can stay the same through an EFS status change, so it doesn't reveal which customers are due for a recheck. The caution holds under the field's other spellings: `updatedAt` in Java and PHP, and `UpdatedAt` in C# and Go.

**"Both `programs.efs` and `programs.edc` should be monitored."**
Only the first is relevant. The `programs.edc` field reports Enterprise Data Controls, a program that a platform can't offer to its customers.